Plan for two code paths when adding fallback behavior to an app on Claude Models on Google Cloud (Anthropic managed). The backup path lives in the SDK and is named `BetaRefusalFallbackMiddleware`. It takes over when the API rejects the server-side option, at which point the rejected field is dropped. The server-side option is the `fallbacks` field, which has beta status on this platform and covers the `"default"` form for Claude Sonnet 5.5.